**Annotated change: adding a news site to a Claude Managed Agents environment**

A briefing agent runs on an environment with `limited` networking, the deny-by-default policy, and now has to read articles with `web_fetch`. The publisher serves its front page at `example.com` and its articles at `www.example.com` and `news.example.com`.

First attempt:

```json
{
  "networking": {
    "type": "limited",
    "allowed_hosts": ["example.com"]
  }
}
```

A bare hostname matches exactly one host. The front page is reachable, but a fetch on `www.example.com` hands the agent an error result.

Second attempt:

```json
{
  "networking": {
    "type": "limited",
    "allowed_hosts": ["example.com", "*.example.com"]
  }
}
```

Both entries are needed to cover everything. The wildcard takes in every subdomain and skips `example.com` itself, which the first entry supplies.

**Side effect to weigh.** `allowed_hosts` is one list serving two consumers. The entries were added for `web_fetch`, which runs on Anthropic's servers, but the sandbox container can now reach the same hosts. With the wildcard, that means every subdomain of `example.com`. Naming only the three hosts in use keeps both the tool and the sandbox narrower:

```json
{
  "networking": {
    "type": "limited",
    "allowed_hosts": ["example.com", "www.example.com", "news.example.com"]
  }
}
```

**The other half of the change.** The environment edit is one of two. The same sites also go in the `allowed_domains` list of the web tool, on its `configs` entry in the agent toolset. The alternative on the tool side is `blocked_domains`, which suits a job where particular sites should be shut out. If the agent also uses `web_search`, that tool's entry gets the same treatment.